**Does an error from the Compliance API's Delete project call mean the project was left untouched, or does that depend on the error?**

It depends on the error. For a claude.ai project in the new projects experience (Claude Enterprise), there are two failure patterns. A 409 Conflict caused by a blocking session is a clean refusal: the API deletes nothing. A 429, or a 503 that carries no error code, is different, because either one can arrive partway through the work, when some of the project's sessions have already been deleted. Those sessions stay deleted. Read the 409 as "nothing was deleted" and read the 429 or codeless 503 as "possibly partly done". To see whether the project itself still exists, call Get project details.